Cache activity can be seen apart from input and output when reviewing Claude Code token usage, because the usage report keeps four counts per model. An example entry for `claude-sonnet-5-5` records 890 cache creation tokens, 3420 cache read tokens, 23100 input tokens and 5680 output tokens. In responses from the Claude API's beta endpoint `GET /v1/organizations/usage_report/claude_code`, those values are `cache_creation`, `cache_read`, `input` and `output`, grouped in the `tokens` object of a `model_breakdown` entry.